**Are the Fable and Mythos models reachable through Claude Models on Google Cloud (Anthropic managed), or just Opus, Sonnet and Haiku?**

Both families are offered, in three versions each, under the same IDs the Claude API uses. The Mythos models are in limited availability.

| Model | Model ID | Note |
| --- | --- | --- |
| Claude Fable 5.2 | `claude-fable-5-2` | |
| Claude Fable 5.1 | `claude-fable-5-1` | |
| Claude Fable 5 | `claude-fable-5` | |
| Claude Mythos 5.2 | `claude-mythos-5-2` | Limited availability |
| Claude Mythos 5.1 | `claude-mythos-5-1` | Limited availability |
| Claude Mythos 5 | `claude-mythos-5` | Limited availability |

Pass the ID as `model` in your request. When your Anthropic organization doesn't have access to the model you name, Claude Models on Google Cloud (Anthropic managed) returns a 404 `not_found_error`.